`grep(Anthropic::MessageParam)` and a `when Anthropic::MessageParam` branch still match typed messages in v2 of the Claude API Ruby SDK (API version `2026-10-21`), although `message.is_a?(Anthropic::MessageParam)` is `false`. Reading the role changed too. An instance built with `.new` has no `:role` key in its `to_h`, and `message[:role]` gives `nil`, while `message.role` still returns the role.

```ruby
# Before
typed = messages.select { _1.is_a?(Anthropic::MessageParam) }
roles = typed.map { _1[:role] }

# After
typed = messages.grep(Anthropic::MessageParam)
roles = typed.map(&:role)
```